**`<img>` with a `data:` URI for SVG from a model**

`<img>` is the sole element allowed to show model-written SVG on hand-written eval and hillclimb pages in the `claude-api` skill's tooling. SVG produced by a model is model output, so it counts as data and is not pasted into the page as markup. These pages also carry a content policy with `img-src data:`, under which images are inlined as `data:` URIs:

```html
<img src="data:image/svg+xml;base64,...">
```